**Briefing: OpenRouter on Anthropic's structured outputs**

**Occasion.** On November 14, 2025, Anthropic put structured outputs into public beta on the Claude Developer Platform. The feature makes responses conform to a developer's JSON schemas or tool definitions. At that point it covered Claude Sonnet 4.5 and Claude Opus 4.1, and Claude Haiku 4.5 support was listed as coming soon. The announcement spotlighted one customer, OpenRouter.

**The customer.** According to the announcement, OpenRouter gives 4M+ developers access to all major AI models through a single, unified interface.

**The statement.** Chris Clark, COO of OpenRouter, said: "Structured outputs have become a really valuable part of the agentic AI stack. Agents constantly ingest and produce structured data, so Anthropic’s structured outputs close a real gap for developers. Agent workflows run reliably, every time, and teams can focus on their customers rather than debugging tool calls."

**Relation to Anthropic's use cases.** Clark's remarks center on agents, as does one of the three accuracy-critical uses that Anthropic named: multi-agent architectures, where consistent communication between agents is critical for a performant, stable experience. The other two uses on Anthropic's list are data extraction for downstream systems that rely on error-free, consistent formats, and complex search tools in which multiple fields must be filled in accurately and conform to specific patterns.